**My provisioning script retries every failed Create Workspace call. It just got `workspace_created_incomplete` while creating one with our S3 bucket. Fine to retry?**

No, exclude that code from your retry logic. `workspace_created_incomplete` means the workspace exists, so don't send the request again.

This applies to Admin API Create Workspace requests that include `inference_data_privacy` settings to attach customer-owned storage under Enterprise Frontier Safeguards (EFS, in beta). The code differs from errors such as `grant_required` or `authorization_check_unavailable`, where no workspace is created. With `authorization_check_unavailable`, for instance, you do resend the request after waiting the seconds given in the `Retry-After` header.